While reading through Anthropic's road trip planner quickstart, a security reviewer wonders what happens if someone edits their browser cookie and pastes in an identifier taken from a different app.

They get a 403. The app treats the `roadtrip_planner_session_id` cookie as input and checks it on every route, for two reasons: the session ID goes straight into an API path, and the server's Anthropic credentials can read every session in the workspace.

The check lives in `ownedSession()` in `src/lib/client.ts`. It passes only when all three conditions hold:

- the session resolves,
- it belongs to the planner agent recorded in `claude-lock.json`,
- it is still live.

An ID from another app does not belong to that planner agent, so the route rejects it.